For a sailing route advisor, the developer has been estimating Claude's reasoning from how long the spinner stays on screen, which says little about tokens. The Messages API response reports the number directly. In the Anthropic Python SDK, `response.usage.output_tokens` holds the output token count, and `thinking_tokens` on `response.usage.output_tokens_details` holds the tokens that Claude spent thinking:

```python
response = client.messages.create(
    model="claude-opus-5-6",
    max_tokens=16000,
    output_config={"effort": "high"},
    messages=[{"role": "user", "content": prompt}],
)
details = response.usage.output_tokens_details
thinking = details.thinking_tokens if details else 0
output = response.usage.output_tokens
```

The `if details else 0` guard comes from Anthropic's code for comparing effort levels, where effort is the setting for how many tokens Claude spends on a response. When the details object is missing, the count falls back to 0 and the script does not try to read an attribute from it. Logging both numbers per request replaces the spinner estimate.